Inviting people and adding, changing or removing members through the Claude Admin API calls for a particular shell setup in a Claude Console organization. The credential for these calls is an access token with the `org:admin` scope, which a user needs the admin role to obtain. Exporting that token is only half of the setup. If an API key is still exported in the same shell, the SDK and the `ant` CLI send that key and leave the token unused. The working arrangement has `ANTHROPIC_AUTH_TOKEN` set and `ANTHROPIC_API_KEY` removed:

```bash
unset ANTHROPIC_API_KEY
```